**Q: Our company already has a Claude organization with SSO and SCIM working, and I'd hate to break it. What happens to it if we add an Enterprise Admin Console organization? We may want a test one as well.**

Your existing organization doesn't change. If it has verified your domain, name its Primary Owner as the Primary Owner of the new organization. The new one, which holds your Claude Desktop 3P configuration, then uses the same single sign-on connection, SCIM directory, and verified domains.

When you want several new organizations, the order matters. Verify the Primary Owner's email domain in the first organization before you ask Anthropic for the next, and name the same Primary Owner each time.